A university's course-planning assistant was briefly attached to the library's Claude Enterprise MCP tunnel by mistake. The install now points at its own tunnel. Before asking an Owner to remove its certificate entry from the library tunnel, the developer needs to learn whether anyone there shares it.

The check is a comparison of certificate authority (CA) fingerprints. She prints the CA fingerprint of the corrected install, then the fingerprint of every install on the wrong tunnel, here the library's. Stopped installs count too. Each install is addressed by its own install name, used in place of `mcp-tunnel` where the name differs.

If another install on the library tunnel prints the same fingerprint, the corrected install's CA stays on that tunnel. Revoking it would make requests fail immediately on any install still using it. With no match, an Owner revokes that CA on the library tunnel's page.